**I ran `pip install anthropic`. How do I send a message and read the reply?**

*Python beginner here. I don't know what to import.*

That command installs the Anthropic Python SDK, and the module to import has the same name, `anthropic`. Create a client with `anthropic.Anthropic()`, then call `client.messages.create` with a model ID, a `max_tokens` value and a list of messages. Each message is a dictionary holding a `role` and `content`. This example sends a prompt to Claude Opus 5.6:

```python
import anthropic

client = anthropic.Anthropic()
message = client.messages.create(
    model="claude-opus-5-6",
    max_tokens=1024,
    messages=[{"role": "user", "content": "Suggest a name for a houseplant"}],
)
print(message.content)
```

The reply from Claude Opus 5.6 is found in `message.content`.